A product manager at a travel company has five Claude features to review before offering Enterprise Frontier Safeguards (EFS). She wants a quick, repeatable test for which ones leave users in control.

Claude Platform's classification uses two questions about what an end customer, one of the company's own customers, can do in the offering:

1. Can they tell Claude what to do in their own words?
2. Can they get back whatever they ask for?

Two yes answers make the offering promptable. A no on either question, or on both, makes it non-promptable. A no counts only if the product enforces it.

Her booking helper accepts free text but returns only answers about the traveler's own bookings. If that limit is enforced, it scores yes and no, and is non-promptable. An open trip-planning chat scores yes twice and is promptable.